Reconnecting a Claude Tag authorization server means re-entering its values, so collect them before you click **Remove**. They come from four places:

- Your own records: **Resource**, **Scope** and **Allowed API paths**, which the console doesn't show.
- The server's row in the **Authorization servers** table: token endpoint, access bundle, allowed hosts, and the audience if one appears.
- The **Edit connection** dialog: any **Methods** and **Path prefixes** limits.
- The connection's row in the connector's **Access from** table: where the connection applies.